Moving a workspace administration script to a cloud-hosted deployment of Claude changes two settings: where requests are sent and how they authenticate. The script may have used a Console Admin API key, an `org:admin` access token or an organization-scoped key before. If the organization runs on Claude Platform on AWS or on Claude Models on Google Cloud (Anthropic managed), its Admin API workspace calls should use that cloud platform's base URL and that platform's credentials instead.